A data engineer wants to know how many tokens Claude actually wrote during a nightly report job that runs on the TypeScript Claude Agent SDK. He first kept only the last result message and noticed the number came out low on nights when background work finished late.

The API reports the true output count when a response ends, and Claude Code adds it to the result message. A `query()` call can emit more than one result, and each result's `usage.output_tokens` covers only its own turn. Summing them gives the main loop's output for the whole call:

```typescript
import { query } from "@anthropic-ai/claude-agent-sdk";

let outputTokens = 0;
for await (const message of query({ prompt: "Summarize this project" })) {
  if (message.type === "result") {
    outputTokens += message.usage.output_tokens;
  }
}
console.log(`Output tokens: ${outputTokens}`);
```

That total leaves out subagents; `modelUsage` includes them.